**Scope of `/loop` tasks in Claude Code**

`/loop` scheduled tasks, which repeat a prompt inside Claude Code, are scoped to the session that created them. When you return to that session with `--resume` or `--continue`, Claude Code restores the tasks that haven't expired, though some exceptions are not brought back. They are not a way to schedule work that is independent of a session. That job belongs to a cloud scheduled task, a Desktop scheduled task, or GitHub Actions.